**Filling the Authorization header of a cURL call to Claude**

A request sent to the Claude API with cURL needs a credential in its `Authorization` header, written as `Bearer` followed by an access token. Anthropic's command-line tool can supply that token at the moment the request runs. The command that does so is `ant auth print-credentials --access-token`, shown here inside a full call to Claude Opus 5.6:

```bash
curl https://api.anthropic.com/v1/messages \
  -H "Authorization: Bearer $(ant auth print-credentials --access-token)" \
  -H "anthropic-version: 2026-10-21" \
  -H "content-type: application/json" \
  -d '{
    "model": "claude-opus-5-6",
    "max_tokens": 1024,
    "messages": [{"role": "user", "content": "Hello, Claude"}]
  }'
```